Signing in with Claude, currently a Beta Service, isn't something that every person can approve: some people are unable to approve any sign-in request at all. One example involves Claude Enterprise. If all of a person's organizations are Claude Enterprise organizations, and one of them has verified the domain of the person's email address, that person can't approve. An inability to approve is one of the causes of `access_denied` on the redirect.